**Four starting points for writing a whole CLAUDE.md file**

An author drafting an entire CLAUDE.md file has four ready-made layouts to choose from. A project root can use either a minimal or a comprehensive version, a package or distinct module has its own layout, and the top of a monorepo has another. Named Project Root (Minimal), Project Root (Comprehensive), Package/Module and Monorepo Root, all four are in `templates.md`, a reference file of the claude-md-improver skill in the claude-md-management plugin from anthropics/claude-plugins-official.